**Default narration level of Claude Fable 5.1 in tool-calling turns**

Claude Fable 5.1 writes fewer user-facing updates during a long tool-calling turn than Claude Fable 5 does. User-facing updates are the text that tells a person what the agent has found and what comes next. This default shows up in two ways: the agent appears idle for minutes at a time, or its closing message reports only the last step instead of the whole task. Higher effort settings and longer chains of tool calls both make the behavior more pronounced.